**Q: I'm new to the math-proof plugin. Suppose a worker in /math-proof:siege proves something stronger than the goal, and the judge decides not to chase it. Is that result thrown away?**

It is kept. The siege skill has a judge keep a ledger, a numbered list of claims marked PROVED, REFUTED or OPEN, with the headline claim tagged [GOAL]. Under the judge's plan brief, a stronger or further result that the judge does not adopt as the goal stays in that ledger as an ordinary PROVED or OPEN line. In the final proof document, the brief places such results in the section titled "Other routes".